**Q: npm install commands for setting up an MCP App by hand?**

A manually configured MCP App in TypeScript takes two commands, one for runtime dependencies and one for dev dependencies:

```bash
npm install @modelcontextprotocol/ext-apps @modelcontextprotocol/server @modelcontextprotocol/node @modelcontextprotocol/express express cors
npm install -D typescript vite vite-plugin-singlefile @types/express @types/cors tsx
```

The first line installs four `@modelcontextprotocol` packages along with `express` and `cors`. Among them, `ext-apps` supplies the MCP Apps helpers for both the server and the UI. The second line installs TypeScript, type definitions for Express and cors, `tsx` for executing the TypeScript server, and Vite with `vite-plugin-singlefile` for bundling the UI into a single HTML file. That bundling setup is optional if you configure CSP (Content Security Policy). Node.js 20 or higher is a prerequisite.